**Deciding whether to retry a Claude Platform OAuth call (beta)**

Retry decisions for PAR (pushed authorization request) and token responses with no string `error` follow a fixed order. A refresh comes first and goes to the refresh-failure procedure whatever its status. Next, an endpoint that Anthropic has switched off isn't retried, and it shows as `501`. After that, `429` and the remaining `5xx` statuses get backoff, with a wait no shorter than any `retry-after` value. Everything else points to a faulty request. Your application should issue these retries itself, since the HTTP client's built-in ones might not trigger.